On the Data retention page of the Claude Console, the dropdown menu at the top is the first thing to check when the section for customer-managed encryption keys (CMEK) isn't visible. It should be set to **Organization**. If nothing appears after that, either your role doesn't include the section or your organization doesn't have CMEK turned on. The section you are looking for is titled **Encryption keys**.